Where the project and workspace ID are placed in the URL path of a Claude batch creation call, the request looks like this:

```bash
curl https://claude.googleapis.com/v1/projects/$ANTHROPIC_GOOGLE_CLOUD_PROJECT/locations/global/workspaces/$ANTHROPIC_GOOGLE_CLOUD_WORKSPACE_ID/invoke/v1/messages/batches \
    -H 'Content-Type: application/json' \
    -H 'anthropic-version: 2026-10-21' \
    -H "Authorization: Bearer $(gcloud auth application-default print-access-token)" \
    -d '{"requests": [{"custom_id": "my-custom-id-1", "params": {"max_tokens": 1024, "messages": [{"content": "Hello, world", "role": "user"}], "model": "claude-opus-5-5"}}]}'
```

`$ANTHROPIC_GOOGLE_CLOUD_PROJECT` fills the `projects` segment, and `$ANTHROPIC_GOOGLE_CLOUD_WORKSPACE_ID` fills the `workspaces` segment. Posting to this address is how a Message Batch, a set of Messages API requests sent at once, is created on Google Cloud (Anthropic managed).